**Troubleshooting: the slides don't match the workbook in a Claude Skills pipeline**

**Symptom.** You adapted the Python reporting pipeline from the Claude Cookbook notebook "Claude Skills for financial applications" (October 15, 2025) and loaded new quarterly data. The Excel file reflects it, but the PowerPoint deck and the PDF still report revenue of $3.2M and 850 customers.

**Cause.** The three steps are independent calls, each with its own prompt and a single Skill (`xlsx`, `pptx` or `pdf`). The workbook is never handed to the later steps. Only the Excel prompt reads from the loaded data, which it embeds as indented JSON in an f-string after keeping five fields per record:

```python
json.dumps(
    [
        {k: v for k, v in q.items()
         if k in ["quarter", "revenue", "gross_margin", "customer_count", "churn_rate"]}
        for q in quarterly_metrics["quarters"]
    ],
    indent=2,
)
```

The PowerPoint prompt is a plain string. It states the slide count, specifies titles, subtitle, metrics, bullets and chart types slide by slide, and closes with "Clean, data-focused design." Its metrics are literal text:

```text
Slide 2:
- Title: "Key Performance Indicators"
- Show Q4 2024 metrics:
• Revenue: $3.2M (+15% QoQ)
• Customers: 850 (+8.9% QoQ)
• Gross Margin: 72%
• Churn Rate: 2.8% (improved from 3.5%)
- Add a simple bar chart comparing Q3 vs Q4 revenue
```

**Fix.** Edit the figures in the `pptx` and `pdf` prompts whenever the data changes, or turn those prompts into f-strings filled from `quarterly_metrics`, the variable that feeds the Excel prompt. Check the insight bullets too, since lines such as "Churn reduction successful" are also fixed text.